**How long a removed Linear record can be recovered**

Thirty days is the recovery window for a record trashed through Linear's GraphQL API, and trashing is what mutations named `*Delete` do. No time limit applies to archived records, which result from mutations named `*Archive`. Passing `includeArchived: true` on a connection (a paginated list field) makes archived records visible in its results. Anthropic's claude-tag-plugins repository describes this scheme under the name soft deletes in the reference for its `linear-api` skill.